A real-estate listings platform is tidying its code into one request builder. The plan is to stamp the same "try another model if declined" option onto every Claude call: live chat, nightly bulk descriptions and an older service with SDK-level retries.

That option is the `fallbacks` field of server-side fallback (beta, Messages API), and it can't go everywhere. A request can't combine `fallbacks` with any of three things:

- batch processing
- a fallback credit token
- the client-side fallback middleware, where the SDK does the retry

So the builder needs a branch. Live chat calls on a supported model such as Claude Sonnet 5.6 can carry `fallbacks` and the `server-side-fallback-2026-07-01` beta. The nightly batch jobs must leave the field off, as must any request with a fallback credit token. The older service picks one approach, either the middleware or `fallbacks`.